A firmware team's agent starts a lengthy build through a custom tool. The build finished on their server a moment ago, and the engineer asks whether Claude's side already treats the job as done.

With async tools on the Claude Messages API, supported by Claude Opus 4.8 and newer, it does not. An async call is a tool call whose first result, the one in the `user` message right after the call, is a running result: a `tool_result` block with `status: "running"`. The call counts as running until its final result, any `tool_result` block for it that isn't a running result, is in `messages`.

The API reads a call's state only from the conversation and doesn't report which calls are running. The application tracks the build itself, and closes the call by adding the build's outcome under the original `tool_use_id`.